The Read tool in Claude Code 2.1.86 (March 27, 2026) switched to a compact line-number format and began deduplicating re-reads of unchanged content, which reduced token usage. Files mentioned with `@` also cost fewer tokens in that release, since their raw string content was no longer JSON-escaped. For users on Bedrock, Vertex and Foundry, version 2.1.86 improved the prompt cache hit rate by removing dynamic content from tool descriptions.